**Q: I moved to Claude Sonnet 5 with thinking disabled, yet outputs of about the same length as before now hit my old max_tokens limit. Doesn't the same text always count as the same number of tokens?**

It does not across these two models. Claude Sonnet 5 uses a new tokenizer that produces approximately 30 percent more tokens for the same text. As a result, a `max_tokens` limit tuned for Claude Sonnet 4.6 might truncate equivalent output on Claude Sonnet 5.

Treat the 30 percent figure as approximate, because the exact increase depends on your content and the shape of your workload. Since `max_tokens` is a hard limit on total output, revisit the value when migrating and raise it where responses get cut off.